**Q: If I use `integrate_datasets` from the scvi-tools skill, I still have to pick variable genes beforehand and cluster afterwards myself, don't I?**

You don't, because the function covers both. `integrate_datasets`, the complete scRNA-seq pipeline in the scvi-tools skill of Anthropic's bio-research plugin, first adds batch labels, concatenates the datasets with `sc.concat` and stores counts in `adata.layers["counts"]`. It then subsets to batch-aware highly variable genes chosen with `flavor="seurat_v3"`. After training, it stores the latent representation in `obsm` and runs neighbors on it, followed by UMAP and Leiden clustering. In the excerpt, `rep_key` is the embedding's name.

```python
sc.pp.highly_variable_genes(
    adata,
    n_top_genes=n_top_genes,
    flavor="seurat_v3",
    batch_key=batch_key,
    layer="counts"
)
adata = adata[:, adata.var["highly_variable"]].copy()

# ... training ...

adata.obsm[rep_key] = model.get_latent_representation()
sc.pp.neighbors(adata, use_rep=rep_key)
sc.tl.umap(adata)
sc.tl.leiden(adata)
```